**Stopping a Managed Agents session from overspending**

To limit what one Claude Managed Agents session can spend, a developer sets a list-cost cap that is enforced. Running spend is visible in `session.usage` events, and a session that reaches the limit pauses with `budget_reached`. The limit is adjustable afterward, since a call to `sessions.update` can move it up, move it down or take it away. This mechanism is the session budget, covered by CJ Avilla in the July 2026 Claude Cookbook recipe "Budgets: cap what a session can spend."